The sample prompt for repurposing a webinar in Claude Cowork reads:

```
Draft a blog post, a LinkedIn thread, and three short social posts from this webinar. Match the voice of our recent HubSpot posts, and lead each piece with the strongest point from the talk rather than a recap of the agenda.
```

It is run against the working folder that holds the webinar's transcript and slides. The wording names the output formats, points Claude to HubSpot for voice, and specifies how every piece should open.